On a film-recommendation site, viewers often click through to a trailer while Claude Opus 5.6 is still writing its suggestions. The TypeScript request handler returns as soon as the browser disconnects, leaving the half-read response behind, and the viewer comes back a moment later with a follow-up question.

The site keeps each chat in the SDK message thread helper (`client.beta.messages.thread({...})`, in `@anthropic-ai/sdk` 1.2.0 or later). A message thread is a beta Messages API feature that holds the conversation on the server for a short time, and the helper can stream a turn on it. A streamed turn occupies the thread, so the code has to finish with the stream before the thread is free for the next turn.

Two endings count: reading the stream to its end, or closing it. The handler's disconnect path should do one of them before it returns, and so should any timeout or error path that abandons a stream.